**Q: Since upgrading our Docker Compose install of self-hosted Claude Managed Agents from 0.14.0, clients on other machines can't reach port 8400. From the host itself it works. Bug?**

That's intended. On Docker Compose, releases after 0.14.0 bind port 8400 to `127.0.0.1` only, the loopback address, so connections from other machines don't get through to it directly.

To serve remote clients, run a TLS proxy on the Docker host and have those clients connect through it. Anyone upgrading a Compose stack from 0.14.0 or earlier with remote clients needs this proxy, so it's worth including in the upgrade plan.